The path in `ANTHROPIC_IDENTITY_TOKEN_FILE` is opened lazily: the Anthropic SDK reads the identity provider's JWT from it at exchange time during Workload Identity Federation. A path that does not exist therefore shows up as a file-not-found error on the first request. Confirm that the projected-token volume is mounted and that the variable matches the real location, for instance `/var/run/secrets/anthropic.com/token`.